When a user tells Claude on iOS "Add milk and eggs to my grocery list," the items go into a list that is already there, since creating or editing the lists themselves is beyond what Claude can do. Working at the level of items, Claude also handles requests like "Remind me to call the dentist tomorrow at 2 PM," sets priorities, notes and due dates, and manages reminders that recur. All of this runs through the Claude iOS app's Reminders integration and needs Reminders access, which Claude asks for when it is missing.